**My browser agent quit after ten requests**

*I adapted Anthropic's no-tool-runner browser example, and on a longer task it just stopped partway with no error. What ended it?*

Most likely the turn cap. That example for the beta browser toolset (Anthropic Python and TypeScript SDKs) has two exits, visible in the Python version:

```python
MAX_TURNS = 10

for _ in range(MAX_TURNS):
    ...  # send the request, collect this driver's calls
    if not calls:
        break
```

The first exit is the `break`, reached when Claude's response holds no `tool_use` block for the driver's toolset. The second is the `for` running out after 10 requests. If your last response still contained browser calls, you hit the second one. `MAX_TURNS` is a constant in the example's own code, so a longer task can use a larger number.